A developer adding outcomes (rubric-graded work loops) to a Claude Managed Agents integration through the SDK has no header to configure. Outcomes have no extra header of their own, and every method under `client.beta.sessions.*` already carries the needed beta value because the SDK attaches it. That value is `managed-agents-2026-04-01`.